A Demo call, according to the call-types guide of the Common Room plugin's call-prep skill, aims to show the product in the context of the prospect's specific needs. The guide lists three prep steps. First, note the features the prospect has already explored and the competitors in their stack. Second, identify whether the audience is a technical evaluator or an economic buyer, and match the depth to that audience. Third, highlight 1-2 features chosen from the prospect's known activity.